A Team or Enterprise member may open a Claude Code project (public beta) and find text such as "Project coordinator is off for your organization. Ask your admin to turn it on." where the message box normally is. In that state, sending messages and starting threads, the sessions Claude runs for each task, aren't possible, while opening, reading, pausing, archiving, and deleting projects still work. The organization has turned Projects off through the **Project coordinator** setting at claude.ai/admin-settings/projects.